Run, tweak, rerun: the developer of a crossword-clue generator on the Claude API has followed that routine for a month and cannot say whether the app improved. They glance at the pass rate, bundle several edits together, take no notes and fix whichever scored cases failed.

The routine resembles hill-climbing on an eval, meaning iterative improvement against a fixed set of scored cases. The loop in `/claude-api hillclimb` is just as simple, and whether it works depends on four disciplines:

- Read the actual transcripts instead of pattern-matching on summary stats.
- Know which change produced which effect.
- Keep a clean record of what was tried.
- Do not tune on the same cases that are scored.

The developer's month broke all four. Under the workflow, the figure reported at the end is the test-set delta versus the starting point.